During a holiday rush, a greeting-card generator hit its rate limit, and its catch-all handler kept resending requests while recording each failure as malformed tool input.

The handler was added because the card-text tool sets `eager_input_streaming: true`, and the Claude Python SDK raises `ValueError` from the stream for tool JSON that it cannot parse at all. That guard should be narrow. It catches only the parse error, and it has a retry cap. The SDK's typed API errors, such as `RateLimitError` and `AuthenticationError`, must be rethrown so that a rate-limit or auth failure is not mistaken for bad JSON.

```python
for attempt in range(3):  # the app's own cap
    try:
        with client.messages.stream(...) as stream:
            message = stream.get_final_message()
        break
    except ValueError:
        continue
```

API errors pass through this code untouched. A broad `catch` in TypeScript has to rethrow them explicitly.